With no listen address configured, a self-hosted Claude Managed Agents server accepts connections at `127.0.0.1:8400`. To make it listen somewhere else, change `server.addr` in the YAML settings file or set `CMA_SERVER__ADDR` in the server's environment. The startup log shows the value in effect and where it came from, in a line such as `server.addr=0.0.0.0:8400 (file)`.